**Pull request: build the download manifest with `jq`**

*What this changes.* Our script saves each Get chat messages response from the Compliance API (Claude Enterprise only, `read:compliance_user_data` scope) as `chat.json`. This change adds a step that turns the file into a manifest, with one line per download.

```bash
jq -c '
  .chat_messages[]
  | ((.files // [])[]           | {listed_in: "files",           ref: .id}),
    ((.generated_files // [])[] | {listed_in: "generated_files", ref: .id}),
    ((.artifacts // [])[]       | {listed_in: "artifacts",       ref: .version_id})
' chat.json > manifest.jsonl
```

*Notes for reviewers.*

1. **The `// []` fallbacks.** A message reports its files and artifacts in `files`, `generated_files` and `artifacts`, and any of them can be `null`. Iterating over `null` would stop `jq` with an error, so each array falls back to an empty one.
2. **The `listed_in` field.** Every array has a content endpoint, and an entry goes to the endpoint for the array that listed it. The downloader routes on `listed_in` alone.
3. **No prefix matching.** IDs are opaque strings for both downloads and metadata lookups. Anthropic's example response has these two IDs in one `generated_files` array, and both go to that array's content endpoint:

```json
{"listed_in":"generated_files","ref":"claude_gen_file_01TbR8wAcCeFhJkLnPqStUvX"}
{"listed_in":"generated_files","ref":"claude_file_01Qm7RzKdTgWnYbVx3HcLpE5"}
```

4. **`version_id` for artifacts.** An artifact is a versioned document that the assistant can revise over several turns. Each revision keeps the artifact's `id` and receives a new `version_id`, and content is fetched by `version_id`. A manifest keyed on `id` would also merge the revisions into one.

*Out of scope.* The script never deletes anything. Deleting files that Claude gave a user is the one operation where the ID prefix matters, and the delete endpoints also require `delete:compliance_user_data`.